Amara coordinates bug triage for a product group that lives in Slack and Jira. She does not want scan results stranded in one more dashboard, and she is tired of people reopening issues that were already dismissed for good reason.

Anthropic built Claude Security, its vulnerability-scanning product, to feed into the tools that a team already uses. Findings can be sent via webhooks, which are automated messages from one system to another, to Slack, Jira, or any ticketing system. When Amara needs a record for tracking and audit, she can export results as CSV or Markdown.

Her second complaint is covered too. Documented dismissals carry forward, so triage decisions made in Claude Security stay visible wherever the team works.